Admin API access on Claude Platform depends on the kind of account. A company that has a Claude Console organization can use the Admin API with that organization. An individual Claude Console account can't create an Admin API key; it first has to set up an organization on the Organization settings page of the Claude Console, at `platform.claude.com/settings/organization`. Organizations on the claude.ai Team plan don't have the Admin API available to them.